# Troubleshooting: `inference_geo` failures in Claude Managed Agents

In Claude Managed Agents, `inference_geo` is a pin in the agent's `model` object that selects the geography serving model requests. The workspace keeps an allowlist of geographies named `allowed_inference_geos`. The entries below concern an agent whose model is configured like this:

```json
{"id": "claude-opus-5-6", "inference_geo": "us"}
```

**A running session refuses its next turn, although it worked earlier.**
Check whether the workspace allowlist has been narrowed. The platform compares the pin with `allowed_inference_geos` at three points: on saving the agent, on creating a session from it, and on each turn that a session serves. A session that passed at creation can therefore fail later. Existing pins get no grandfathering, since workspaces depend on them for compliance.

**New sessions cannot be created from an agent that saved successfully.**
The same narrowing explains this. Once the pinned value has left the allowlist, the agent can no longer be used to start sessions with that pin.

**Can the blocked session be moved to another geography?**
It cannot. A session keeps its pin for its whole lifetime. The pin is chosen either on the agent or, for one session, through a `model` override supplied when that session is created, so a different value requires a new session.

**A request that sets `inference_geo` returns a 400.**
Look at the model ID. A model without support for geographic inference pinning rejects the setting with a 400 error. Use a model that supports pinning, or remove the key.